Ahead of a call with a travel agency, a support lead at an itinerary-building service plans to share a screen showing the review item that carries the agency's ID. The service offers Enterprise Frontier Safeguards (EFS), and the item is a Safety Case.

Sharing it untouched could reveal messages that belong to other agencies. A Safety Case that names one customer's user profile can also list other customers' messages.

Before the call, the team trims what it will show. It takes each message ID in the Safety Case and looks it up in the service's own log of message IDs, which reveals the customer behind that message. Only the messages that the service sent with this agency's user profile stay in the view, and the rest are left out.